**What to confirm before attaching a key on Claude Platform on AWS**

Attaching a customer-managed encryption key (CMEK) on Claude Platform on AWS fails if any answer below is no:

- Is the key enabled?
- Is it a single-Region key?
- Does it live in the workspace's AWS account?
- Is it in the workspace's region?
- Does the principal you're signed in as hold all three required permissions on the key?

Those permissions are `kms:DescribeKey`, `kms:Encrypt`, and `kms:Decrypt`.